**Q: Can you walk me through the steps of `review-changes`, the sample skill in the `code-quality` template of create-cowork-plugin?**

In that template, from Anthropic's knowledge-work-plugins repository, `review-changes` first tells Claude to get the list of changed files:

```
git diff --name-only
```

For each changed file, Claude is then instructed to do four things:

1. Read the file.
2. Check it for style violations against `coding-standards`, another skill in the same sample plugin.
3. Identify potential bugs or anti-patterns.
4. Flag any security concerns.

The skill ends with a summary that gives the file path, the issue severity (Error, Warning, Info), a description and a suggested fix. Its trigger phrases include "review my changes", "check this diff" and "review for style violations".